**Q: Short version, please: which problems should a founder expect at the Scale stage?**

Anthropic's Founder's Playbook, a guide to building an AI-native startup, lists four challenges for the Scale stage. The first is delegating the operational layer, so that systems run reliably without being babysat. The second is scaling technical operations, because customers want the organization to be a dependable infrastructure partner. The third is scaling organizational functions such as hiring, payroll, accounting and legal operations. The fourth is building a go-to-market (GTM) function, since the guide says organic growth has a ceiling.